Sketching the architecture of a car-wash chain's reporting agent on a whiteboard, a developer draws one large box and writes everything inside it: the code that decides each step, the record of past turns, the passwords, and the shell. A colleague asks which of those the shell could actually touch.

On Claude Managed Agents (beta), the drawing needs two regions. The sandbox, where the agent's commands execute, contains the `bash` tool and the file tools. Three parts are deliberately kept out of it: the agent loop that drives the work, the session history, and the secrets stored in vaults. The loop and the history reside on Anthropic's servers. One detail belongs on the whiteboard too: when a vault credential is supplied as an environment variable, code in the sandbox sees a placeholder and not the secret.